**Is the learner workbook in the AI Fluency pK-12 trainer kit meant for students or for me as the facilitator?**

It is for neither. The learner workbook in Claude Academy's "AI Fluency for pK-12: Train the Trainer" kit is for the teachers attending your session. As the facilitator, you hand it to them. It is a hands-on companion to the workshop, and it lets the teachers practice the 4Ds of AI Fluency themselves. Your own materials for leading the session are the other two pieces of the kit: the deck that you project and the facilitator guide with key points and activity setup for each slide.